One shared config file was meant to tidy up a catering company's three Claude integrations: a menu writer on the Messages API, an older order bot on OpenAI SDK compatibility, and an event-staffing agent on Claude Managed Agents. The plan was a single reasoning setting for all three.

Thinking is set up differently in each place, so one value can't serve them all.

| Integration | How thinking is set |
| --- | --- |
| Messages API | The `thinking` field accepts `type` `"adaptive"` on models that support it. |
| OpenAI SDK compatibility | `"adaptive"` is refused with a 400 error. |
| Managed Agents | There is no `thinking` field; Managed Agents chooses the configuration. |

Adaptive thinking means Claude determines whether and how much to think, and Managed Agents applies it without being asked. The exception is Claude 4.5 models, where it uses extended thinking against a fixed token budget that developers can't change. The `"adaptive"` setting therefore belongs only in the menu writer's requests.